`max_jwt_lifetime_seconds` sets the token lifetime that an Anthropic federation issuer accepts in Workload Identity Federation with the Claude API. Azure managed identity workloads need it at `86400`, because their Microsoft Entra tokens carry up to 24 hours between `iat` and `exp`. Both the 1-hour default and the `7500` set by the Claude Console's **Connect workload** wizard are too low, and the token exchange fails until the value is raised.

```json
{
  "name": "azure-prod-tenant",
  "issuer_url": "https://login.microsoftonline.com/<TENANT_ID>/v2.0",
  "jwks": { "type": "discovery" },
  "max_jwt_lifetime_seconds": 86400
}
```